**What counts as proof that a check passed**

Neither a statement from Claude that a refund was approved nor an email relayed by a tool saying "approved" is proof. Only information from the approver or the checking system itself should go into the records that an application keeps. Until those records show that the approval or check passed, the risky tool call gets refused. Developers should follow this practice with async tools, the Claude Messages API feature that marks a call `status: "running"` and delivers its result later.